The Plugins API, the part of the Claude API that includes Get Plugin Marketplace (`GET /v1/organizations/plugin_marketplaces/{marketplace_id}`), is offered to Claude Enterprise organizations and no others. Two exclusions are explicit. A Claude Platform organization, also called a Claude Console organization, cannot use it. An organization that has HIPAA readiness enabled cannot use it either.